**Q: I'm building a remote MCP server with OAuth for use as a Claude custom connector. What does my auth server need so users stay signed in?**

Your authorization server needs to issue refresh tokens; that is what keeps people signed in to a custom connector. Check the server's metadata as well. Claude requests the `offline_access` scope when your authorization server's metadata lists it in `scopes_supported`. So there are two things to confirm on your side: that the authorization server issues refresh tokens, and, if you want Claude to ask for `offline_access`, that this value appears among the entries of `scopes_supported` in the metadata.